**I assumed old spend caps get cleaned out by the retention sweep along with everything else. Will a cap I set last year eventually disappear?**

It won't. In the Claude apps gateway, the configured caps and pooled budgets live in the `spend_limits` table, and they're kept until they're deleted via the API. No retention window in months or days applies to that table, unlike `spend`, `admin_audit`, and the other spend-related tables that the hourly sweep trims. To remove a per-user cap you no longer want, call the admin API:

```
DELETE /v1/organizations/spend_limits/{id}
```

You can find existing caps by listing `/v1/organizations/spend_limits`, which returns results ordered by creation and pages with `spl_…` IDs.